# To a new teammate: what "rolled back" means for our Compose stack

Welcome aboard. You're joining just after we redeployed release 0.16.x of self-hosted Claude Managed Agents on Docker Compose, so here is what we did and what you'll notice.

Once the old release was up, we brought things back in a fixed order. Any port-forward and any workers that had been stopped were restarted first. Next we started a session and asked the agent to run a command. The command ran, and only then did we start the clients. Had that check failed, or any rollback step before it, we would have troubleshot the deployment and left the clients stopped.

One job is postponed on purpose. Idle cleanup, which deletes the `/workspace` files of sessions that have been idle for a set time, is off. Two conditions each require that: running 0.17.x or earlier, and having recently restored a backup. We didn't restore, but we meet the first condition, so cleanup stays off for as long as we're on this release and the limit returns only after we upgrade again. Idle sessions keep their files in the meantime, so please watch disk space during your shifts.

You may also hear that a session's earlier files have vanished from `/workspace`. Releases 0.16.x and earlier don't mount session volumes, the storage on disk that holds those files. The volumes still exist, and we can copy files out of them for whoever asks. Tell people as well that a file written on this release lasts only until its sandbox stops.